Stable at the feature level and beta for two retry methods is the status a team finds when planning for declined Claude requests. Server-side fallback and client-side fallback are the beta parts. The stable marking appears on seven platforms: Microsoft Foundry, Claude Models on Google Cloud (Google managed), Claude Models on Google Cloud (Anthropic managed), Claude Platform on AWS, Amazon Bedrock (bedrock-runtime), Amazon Bedrock, and the Claude API. It belongs to refusals and fallback, the feature covering safety classifier declines and retries on another model.